**Hey, I'm saving everything from the Claude Managed Agents stream to my database, but `event_start` and `event_delta` never turn up when I list the session's events afterwards. Are they getting lost?**

Nothing is lost. `event_start` and `event_delta` are live-preview events, and they exist only on the stream at `GET /v1/sessions/{id}/events/stream`. They are not persisted events. A persisted event carries its own `id`, `type` and `processed_at`, whereas a preview carries only the `id` of the event it is previewing. Use that `id` to tie a preview to the event it stands for, and don't apply a schema that requires `processed_at` to these two.